**Q: I thought copying and trusting the folder always gets a Code session imported. Are there sessions where that doesn't work?**

Yes. A Claude Desktop on third-party (3P) import doesn't move a Code session in these cases:

* The import's last screen lists its folder under **Folders with Code sessions that can't be imported**.
* On Windows, its folder is on a mapped network drive.
* You started the session without choosing a folder. The last screen doesn't list a folder for such a session.

For any of these, ask your administrator to copy your data rather than use an export. Sessions that ran on an SSH host or in Windows Subsystem for Linux (WSL) also don't move with an export and import.